Permanently removing a Confluence page through the v2 REST API requires admin and the boolean `purge` parameter. A plain delete call is only a soft delete that sends the page to the trash. Removing a draft uses a separate boolean, `draft`. Both options belong to `DELETE /api/v2/pages/{id}`, as Anthropic's confluence-api skill in the claude-tag-plugins repository documents it.

```
DELETE /api/v2/pages/{id}?purge=true
```